A script that schedules replacement of an organization's Claude API keys needs to know when each one expires. On July 8, 2026, the same day that the Claude Console started offering an expiration at key creation, the Admin API made this information readable programmatically. The script calls List API Keys and reads, for every key returned, the field named `expires_at`.